Every morning Rafael, a systems administrator, opens a terminal, which lands in his home directory, and types `claude` to ask about shell scripts. He accepts the dialog asking whether he trusts the folder, and he notices that the answer isn't remembered the way it is in his project folders. He has checked file permissions and reinstalled, with no change.

Nothing is broken. That prompt is Claude Code's workspace trust dialog, and accepting it lets a folder's files run commands on the computer. If the dialog is accepted in the home directory itself, Claude Code doesn't save the trust.

Rafael can start Claude Code from the folder that holds his scripts instead. There the trust is stored: keyed on the git repository root if the folder is in a repository, or on the directory he started from if it isn't.